Samira administers cloud infrastructure and wants ready-made tools so that a Claude application can work with her company's services. She assumes that only Anthropic can publish such tool packages, and she has been waiting for one to appear for each service on her list.

The assumption is wrong. In the Model Context Protocol (MCP), pre-built tools come from MCP Servers, which wrap an outside service so that Claude can use it, and anyone can create an MCP Server implementation. Service providers often make their own official implementations. A provider like AWS, for example, might release an official MCP Server with tools for its various services. For each service on her list, Samira can check whether the provider offers an official MCP Server or whether someone else has written one. Her own team can also create one.